The citations feature of the Claude API covers text only. Claude can point to written passages in the documents you provide, but it cannot cite an image. The limit holds for PDFs as well: the text that the API extracts from a PDF is citable, while images contained in that PDF cannot be the target of a citation.